**Q: Surely the page that Project Artifact generates loads a stylesheet from somewhere external? Most generated dashboards I've seen do.**

It doesn't. The Project Artifact plugin for Claude produces a self-contained HTML page with all of its styles embedded inline, and the page has no external dependencies.

Two other display properties come with it. The page supports both light mode and dark mode, and it is fully responsive. Once the plugin has generated this HTML status page from your project's sources, it publishes the page as a private artifact on claude.ai.